# Timeline of developability work cited by binder-gauntlet

The thresholds reference of the binder-gauntlet skill (anthropics/life-sciences) cites these studies for binder developability.

- **2004:** TANGO addresses β-aggregation (Fernandez-Escamilla et al.).
- **2007:** AGGRESCAN (Conchillo-Solé et al.) defines a hot spot as five or more consecutive residues, none of them proline, whose windowed propensity exceeds a threshold. Its window is 5 for up to 75 residues and 7 for up to 175.
- **2009 and 2012:** Chennamsetty et al. and Lauer et al. are cited for spatial aggregation propensity (SAP) and the Developability Index.
- **2014:** Sydow et al. supply antibody data on chemical-liability motifs.
- **2015–2022:** The sequence-based tools are CamSol (2015), Protein-Sol (2017) and NetSolP (2022), and Aggrescan3D 2.0 (2019) works from structure.
- **2017:** Jain et al. test 137 clinical-stage mAbs in 12 biophysical assays, and approved mAbs carry the fewest flags.
- **2019:** The Therapeutic Antibody Profiler (Raybould et al.; 242 clinical-stage Fvs) offers five guidelines on total CDR length, CDR-vicinity surface-hydrophobicity patches, positive- and negative-charge patches, and Fv charge symmetry. Lu et al. subject 131 antibodies to forced degradation at low and high pH. Li & Shah's size-parameterised two-pore PBPK model predicts plasma pharmacokinetics (PK) across protein sizes a priori.

The antibody flag sets serve for orientation only, because they are calibrated on clinical IgGs and do not transfer to other folds. From the degradation data, Asn-Gly is by far the most labile motif for deamidation and Asp-Gly the most labile for isomerisation, with rates depending on local flexibility and exposure.

On PK, the reference notes renal filtering for proteins well below albumin's 67 kDa (practical cut-off ≈ 30–50 kDa), giving ecallantide (7 kDa, 2.0 h) and anakinra (17 kDa, 4–6 h) as half-life examples. Non-antibody proteins have no validated sequence-to-PK model, and format sets half-life.